**How Claude flags an app from a connector added by address**

A connector that someone adds to Claude by its address, without going through the Connectors directory, has not been reviewed by Anthropic. Such a connector carries the Custom label. If it is an interactive connector, meaning it displays its service's app inside the conversation, Claude can also flag it while that app is open. The mark that accompanies the Custom label in this situation reads **Unverified**.